Interleaved thinking, Claude's reasoning between tool calls, is HIPAA eligible on Claude Platform. It is also eligible for zero data retention, though restrictions apply to Covered Models for that status. One endpoint is listed as applicable to both data handling statuses, and it is `/v1/messages`.